Launching the same agent session manually every week stops being necessary once the agent can start that session itself. In Claude Managed Agents, the beta feature that provides this autonomy is the scheduled deployment, which begins sessions according to a cron schedule. Keep the organization-wide count in mind as recurring jobs accumulate: 1,000 deployments is the supported maximum per organization, and Anthropic support is who to ask about going past it.